A finance lead at a fast-growing US startup is comparing insurance providers. She wants to know who serves companies like hers and whether the provider answers questions quickly or leaves her team buried in paperwork. One candidate is Newfront, a modern insurance platform based in North America. According to Anthropic's customer case study, Newfront serves 20% of US startups with unicorn status. It uses Claude through the Claude Platform for two purposes: automating tedious insurance tasks and providing instant support. The case study lists three results. HR teams save one month per year while employees get 24/7 personalized support, document processing costs fall by 60%, and legal teams receive instant contract reviews.